**How to list the remote sessions of one project with the Compliance API**

In the new projects experience, a project's conversation and every thread in it run as one or more remote sessions. Claude Enterprise organizations can list them with a Compliance Access Key that has the `read:compliance_user_data` scope.

1. Get the project's ID from the List projects endpoint. Only projects where `is_coordinated` is `true` qualify, because the filter accepts IDs from the new projects experience alone.
2. Limit the request to exactly one organization. When your key reads several, send the project's `organization_uuid` as the single `organization_ids[]` value.
3. Send between 1 and 10 `project_ids[]` values, for projects holding no more than 5,000 sessions in total. Leave `user_ids[]` off, as the two filters can't be combined. A violation of any of these rules gets a 400.

```bash
curl --fail-with-body -sS -G \
  "https://api.anthropic.com/v1/compliance/apps/sessions/remote" \
  -H "x-api-key: $ANTHROPIC_COMPLIANCE_ACCESS_KEY" \
  -H "anthropic-version: 2026-10-21" \
  --data-urlencode "organization_ids[]=91012d09-e48b-438e-a489-1bebfd8fa6f9" \
  --data-urlencode "project_ids[]=chan_01Hq7ZkXw3Tn5vB8mRc2LdPy"
```

Entries for the conversation and threads show `"product_surface": "claude_projects"`, the `chan_` ID in `claude_project_id`, the project's owner in `user`, and `"agent_id": null`. If a thread runs on a user's machine, the local session endpoints can return it too, and nothing in either record points to the other.

The filter recovers some sessions that an unfiltered list skips. These include sessions begun before the Compliance API covered these projects for your organization. The unfiltered list also omits runs of the project's Claude Code scheduled tasks that have a session of their own. One gap remains either way: sessions that started before November 13, 2026 can be absent.